# Scenario: reconnecting Claude Desktop to a reinstalled server over SSH

A team reinstalls its build machine, `devbox`. The next time Sam opens an SSH session to it in Claude Desktop, Desktop refuses the host key, the key that identifies a machine at connection time. A reinstall explains a new key, but something intercepting the connection would also present one, so Sam still checks. Had nothing changed on a machine he had used before, the right move would be not to connect at all.

**With a Review new key button.** Sam selects it and sets the displayed fingerprint beside the machine's own. A match lets him choose **Trust new key**, knowing that it replaces all keys saved for `devbox`. A mismatch means **Cancel**, no connection, and a message to the person who manages `devbox` stating which fingerprint Desktop displayed.

**With a command or setting named in the error.** Sam follows Desktop's instruction, under the same condition that the key's fingerprint matches the machine's own before he trusts it.

**With neither.** If Desktop offers no button, command or setting, shows `Couldn’t show the new key`, or refuses the key again, Sam moves to a terminal on his computer and runs `ssh` there. Suppose `ssh` warns that the host key has changed. He compares the fingerprint in the warning with that of the machine it names, and he stops if the two differ or if he has no way to check. Only after a match does he find this part of the warning:

```text
Offending <type> key in <file>:<line>
```

He opens that file in a text editor, deletes the line it points to, and runs `ssh` again.